The IT calendar at a car-wash chain is filled by a sync job. Its developer found a date attached to each Claude security sign-off, read it as a friendly "look at this again" reminder, and filed it as low priority.

That date is a hard stop. On the Security posture page in claude.ai, an attestation is a person's recorded statement about a control, and its `review_date` is its end date. When the date arrives, the attestation is no longer in effect. Saving an attestation sets the end date 90 days after the save, unless the person chooses to save without one.

The calendar entry should therefore read "expires" and alert ahead of time. It can also go stale early, since an attestation ends when someone clears or changes it, and the Compliance API Activity Feed records both of those actions.